**Q: Naming check for hand-written code in the Anthropic C# SDK: it's `ApiKey` rather than all caps, and `Id` even though generated code says `ID`, right?**

Correct on both. REVIEW.md in anthropics/anthropic-sdk-csharp reports as Important a new hand-written public name, parameter or option with a word in the wrong case. In PascalCase and camelCase, an initialism is written like a word (`ApiKey`, `AwsClient`) unless it has two letters (`IPAddress`). `Id` and `Ids` are the required forms, even where generated code has `ID`. A product name that isn't an initialism keeps its capitals, as in `GitLab`. The rule exempts a name that overrides or implements an existing one, and one that is the same option on another client.